**What's the practical difference between `append_messages` and `break` when I want to stop a tool call in Claude's Python tool runner?**

Only one of them stops the function. After `runner.append_messages(message, tool_results)`, the tool function still runs, even though you supplied results yourself. Leaving the loop with `break` does stop it, but the call stays pending, so close the runner first:

```python
for message in runner:
    if should_stop(message):  # your own check
        runner.close()
        break
```

That ends the run, though. To refuse a single call and let the conversation continue on the Python runner (beta), put the check inside the tool function and return a "user declined" result instead of executing. For human-in-the-loop approval in general, a manual loop is the recommended route.